A newly hired designer asks what the team decided about the onboarding flow. She wants the decision itself, and she also wants to be able to open the original thread. The search skill in Anthropic's enterprise-search plugin tells Claude to synthesize results into answers instead of just listing raw search results, and to include source attribution so users can dig deeper. For factual or decision queries, its format puts the answer first:

```
[Direct answer to the question]

Sources:
- [Source 1: brief description] (~~chat, #channel, date)
- [Source 2: brief description] (~~email, from person, date)
```

Here `~~chat` and `~~email` are placeholders for the connected chat and email tools. The channel, sender and date let the designer trace each point back.